Adaptive thinking is permanent on Claude Sonnet 5.6, which makes effort (`output_config.effort` in the Messages API) the main lever for thinking and cost. A thinking type of `"disabled"` or `"between_tools"` draws a 400 error at every effort level. Code migrated from a thinking-off setup should drop the `thinking` field and begin at `low`, as this Python SDK request does:

```python
client = anthropic.Anthropic()

response = client.messages.create(
    model="claude-sonnet-5-6",
    max_tokens=4096,
    messages=[{"role": "user", "content": "Label this review as positive or negative: great battery"}],
    output_config={"effort": "low"},
)
```